An engineering manager named Priyanka is estimating how long it will take her team to wrap Zoom's user and group provisioning calls in a small library. Before assigning the work, she needs to know how big the surface is.

The Zoom Plugin's SCIM2 reference in Anthropic's knowledge-work-plugins repository gives the count. By its coverage table, the Zoom SCIM2 API has 11 endpoint operations, spread over 4 path templates and grouped under 2 tags. An operation is one HTTP method on one path, and a tag is the category under which operations are grouped.

The Group tag holds 5 operations and the User tag holds 6, which together make 11. Priyanka can split the library along the same line: five group calls for one developer and six user calls for another.